**Tool names for querying, importing and exporting data**

Executing queries, exploring data, and importing or exporting it are reflected in six tool names available to Claude. Exports account for two names, `export_data` and `export_activity_data`, and imports for one, `import_data`. Exploration appears as `explore_data`, while query execution appears as both `execute_query` and `execute_async_query`. These six belong to the 24 tools shown for CARTO, "The Agentic GIS Platform", in the Claude marketplace.